Keiko maintains a large codebase and wonders which Claude models suit serious coding work, and whether a model can take in a great deal of material at once. One topic of the on-demand Anthropic and Lovable webinar "Building for production ready use-cases: How Lovable scales with Claude" speaks to this directly. It covers Claude Opus 4.1 and Sonnet's 1M context window, which was new when the webinar was announced. A context window is the amount of material a model can consider at one time. Anthropic's webinar page claimed that Claude Opus 4.1 and Sonnet's 1M context window "provide unmatched performance for production coding tasks." That is Anthropic's own claim, made about those models at that time, and the webinar presents how they serve production coding.